**Q: I keep uploading the same stage definitions PDF and re-explaining my rules whenever I start a chat with Claude about renewals. There has to be a better way?**

Create a project. A Claude project brings together the files you use repeatedly and the instructions you want Claude to follow each time. Every chat you start inside the project uses them, so you don't attach the PDF or explain your rules again. Renewals are a good fit, as is any sales work that relies on the same files and instructions, such as a territory, a key account or a product line. After setting it up, start your new renewal chats in that project.